Suppose a Zoom Meeting SDK signature is generated for role=1, which means start as host, but the user then joins; the reverse mismatch is just as much a problem. Using the wrong secret, formatting the meeting number field `mn` incorrectly, or letting `exp` or `tokenExp` expire are three further mistakes. The Zoom plugin's Meeting SDK Signature Playbook groups all four as common causes of the "Invalid signature" failure.